Putting a monthly ceiling on a support team's workspace on Claude Platform is done in the Claude Console. Visit `platform.claude.com/spending/spend-limits`, pick that workspace in the dropdown below **Workspace limits**, and use **Set limit** or **Adjust limit** beside **Monthly spend limit**. The result is a workspace spend limit. On Claude Models on Google Cloud (Anthropic managed) and on Claude Platform on AWS, the default workspace cannot be given one.